**Runbook: replacing the tunnel token or the server certificate of an MCP tunnel**

Scope: an MCP tunnel on Claude Platform (research preview), deployed with Docker Compose, whose setup outputs are stored at `dir:/data`. The tunnel token and the proxy's server certificate are replaced by different subcommands of the `setup` binary.

**Background.** `setup init` performed the original provisioning. It attaches to an existing tunnel, or creates one if no tunnel ID is supplied. It then generates a CA and a server certificate, registers the CA, retrieves the tunnel token, and writes everything to the output destination.

**Procedure A: rotate the tunnel token**

1. Look up the `--token-version` used last time. A deployment based on the Compose example began with `1`, as the Helm chart also does.
2. Run `setup init` again with a different value. The flag is a change-detection string with no default, and a new value triggers the rotation.

```bash
docker compose run --rm setup init \
  --api-url "$API_URL" \
  --output dir:/data \
  --token-version 2
```

3. Keep `--output` on the existing destination. The command above omits `--tunnel-id`, which ordinarily creates a new tunnel, but a tunnel ID already stored in the output is reused on re-runs. To name the tunnel explicitly, pass its `tnl_...` ID with `--tunnel-id` or through the `TUNNEL_ID` variable.

**Procedure B: replace the server certificate**

```bash
docker compose run --rm setup renew-cert --output dir:/data
```

`setup renew-cert` issues a new server certificate signed by the CA that is already stored. No API calls are made. The subcommand accepts three flags: `--output`, `--cert-duration` and `--renew-before`.